**List Workspace Rate Limits (Claude API, beta)**

List Workspace Rate Limits is one of the Claude API's beta organization endpoints, and its job is to list a workspace's rate limits. It uses the `GET` method. The path begins with `/v1/organizations/workspaces/`, continues with the `{workspace_id}` of the workspace being asked about, and ends in `rate_limits`.

```
GET /v1/organizations/workspaces/{workspace_id}/rate_limits
```